**Q: What is the SAP Fiori MCP Server, and which Claude tool does it work with?**

The SAP Fiori MCP Server is a plugin in the Claude plugin marketplace, with its listing at claude.com/marketplace/plugins/sap-fiori-mcp-server. It is made for Claude Code. The listing describes it as an "MCP server for SAP Fiori development tools for Claude Code", which means the plugin takes the form of an MCP server, and what that server provides to Claude Code is tooling for SAP Fiori development. To find it, look in the marketplace under the name SAP Fiori MCP Server.